**Q: Two tutorials, two styles: one creates a bare Anthropic client in Go, the other passes the OpenTelemetry tracer provider into it. Which one is wrong?**

Neither is wrong. The Anthropic Go SDK can get its tracer provider by either route. In the first, you register the provider through the `otel` package, before the first call to be traced, and construct the client with no arguments:

```go
otel.SetTracerProvider(provider)
client := anthropic.NewClient()
```

In the second, you give the provider to a single client as a constructor option:

```go
client := anthropic.NewClient(option.WithTracerProvider(provider))
```

So the bare client in the first tutorial relies on the `otel.SetTracerProvider` call, while the second tutorial names the provider for that particular client.